**Anthropic's Sales team and multiple Claude Enterprise plans**

Anthropic's Sales team is the contact for customers interested in purchasing multiple Claude Enterprise plans. This differs from the process on Claude Team plans, where a customer creates multiple teams by purchasing multiple Team plans and starts each new one directly on the team creation page by naming the team.